A print-on-demand poster shop already runs Keycloak, the open-source identity server, and its lead developer hopes to point the shop's order-routing agents at it with default settings. The agents run in a self-hosted Claude Managed Agents deployment, which signs workload authorization grants that Keycloak accepts before issuing tokens for the shop's MCP server.

Defaults leave a gap, because Keycloak doesn't check a grant's `typ`, `agent_id`, or `resource`. The realm setup makes up for each one. A realm for only one deployment's agents and one MCP server with one tenant stands in for `resource`. A required `platform` claim limited to `managed_agents` stands in for `typ`. A separate user for each agent and subagent stands in for `agent_id`. No step can be skipped.

Before the realm goes into use, the developer runs the tests for accepting grants, and the deployment operator's own tests must be run too.